Three volunteers share the Facebook Page of an animal shelter, and posts keep slipping because nobody knows who is writing what or which photos must arrive first. Tomasz, who chairs the group, wants a schedule for the coming month that they can actually keep. The skill that fits is `facebook-post-content-calendar`, part of the Claude marketplace plugin Facebook Posts Skills - Automations.app. As the plugin's listing describes it, this skill plans a realistic organic Facebook Page calendar with four elements: themes, timing hypotheses, owners and dependencies. Owners address Tomasz's question of who writes each post, and dependencies address what has to be ready beforehand. Timing appears in the calendar as hypotheses. The skill is meant for organic Page posts only. Ads, Reels and publishing are outside what it does.